**Q: Since Claude reads the JSON of my `browser_state` block, should my prompt explain the field layout, or should I add a formatted copy?**

The premise is off: the model doesn't read that JSON. In the Claude Messages API, a `browser_state` block is what you place in `tool_result` content to report open tabs and side effects after a browser toolset member call. The server renders the model-visible text from the block, and the model never sees the raw fields such as `tabs` or `state_changes`.

Your part is to supply accurate structured data, for example:

```json
{
  "type": "browser_state",
  "tabs": [{"tab_id": "t1", "title": "Home", "url": "https://example.com", "active": true}]
}
```

What reaches the model is the server's text rendering of that data, so a prompt describing the JSON layout would describe something the model isn't shown.